Getting from a data question to a delivered answer takes six stages in Anthropic's Data Analyst plugin. Claude is told first to understand what is being asked, then to gather the data and analyze it. Next it validates the results, presents the findings, and adds a visualization where one helps. This sequence is the workflow written into the plugin's `/analyze` skill.